**Reference card: files and commands in Anthropic's PDF Skill examples**

Anthropic illustrates Agent Skills with two PDF examples. One shows how `SKILL.md`, the main instruction file, links to reference files. The other shows a workflow that runs scripts.

**Files in the `pdf-processing` high-level guide**

A short pdfplumber snippet for extracting text is inline under "Quick start". The "Advanced features" section links three files, each loaded by Claude only when needed.

| File | Holds |
|---|---|
| `FORMS.md` | The complete form filling guide |
| `REFERENCE.md` | The API reference with all methods |
| `EXAMPLES.md` | Common patterns |

**Steps in the PDF form filling workflow**

| Step | Action |
|---|---|
| 1. Analyze the form | `python scripts/analyze_form.py input.pdf` |
| 2. Create field mapping | Edit `fields.json` |
| 3. Validate mapping | `python scripts/validate_fields.py fields.json` |
| 4. Fill the form | `python scripts/fill_form.py input.pdf fields.json output.pdf` |
| 5. Verify output | `python scripts/verify_output.py output.pdf` |

Step 1 writes the form's fields and their locations to `fields.json`. In Step 2, Claude enters a value for each of those fields. Errors reported in Step 3 have to be corrected before Step 4 fills the form.

**When the last check fails**

A final verification step can route Claude to an earlier point in the workflow. Here the instruction reads "If verification fails, return to Step 2," so Claude revisits the field mapping. Anthropic's no-code research synthesis workflow ends with a comparable line, "If citations are incomplete, return to Step 3," where Step 3 is cross-referencing claims.